**Which endpoint field answers which question**

To choose what a Claude API organization webhook endpoint (beta) receives, list one or more event type strings at creation in `enabled_events`. Labels for your own use go in the optional `name` and `description`. Whether the endpoint is on shows as `enabled` or `disabled` in `state`. If Anthropic turned it off, the explanation is in `disabled_reason`, which is otherwise an empty string. Creation and last-change times are Anthropic-set values in `created_at` and `updated_at`, and the `wep_`-prefixed identifier that Anthropic assigns is `id`.

```json
{
  "enabled_events": [
    "external_storage.failed",
    "external_storage.recovered"
  ]
}
```